**Reading a known page versus looking something up**

*Sometimes I already have the link to a changelog, and sometimes the agent has to go find information. Is that one tool or two in Claude Managed Agents?*

Two. The built-in toolset, `agent_toolset_20260401`, has `web_fetch`, which fetches content from a URL, and `web_search`, which searches the web for information. Your changelog link is a job for `web_fetch`; the open-ended lookup belongs to `web_search`. Each has its own name, so each can be configured separately.

Check your platform before relying on them. Amazon Bedrock offers neither tool. An agent running there can still search by using AWS's Web Search Tool through Amazon Bedrock AgentCore Gateway. Claude Managed Agents is a beta feature, with beta header `managed-agents-2026-04-01`.